**Following a session through Claude API webhook events**

A session that is created, pending, running, idled, in need of action, archived or deleted has a matching event type in the Claude API beta webhooks. The triggering session's ID arrives in `data.session_id`, a string. The corresponding `data.type` values, which are among the session event types, are `session.created`, `session.pending`, `session.running`, `session.idled`, `session.requires_action`, `session.archived` and `session.deleted`.